A climate-modeling team has two sets of unfinished analyses, one reasoned out by Claude Opus 5 and one by Claude Mythos Preview. The developer wants a single model to continue both and was leaning toward the newest, Claude Fable 5.2.

For the Mythos Preview set, that choice loses the work. Its thinking blocks, the reasoning resent to the Claude API with each request, are kept only on a move to Claude Fable 5 or Claude Mythos 5. Any other destination, including Claude Fable 5.1 and Fable 5.2, answers without them, and the API raises no error about the drop.

Fable 5 and Mythos 5 also read Opus 5's blocks, so either one can take over both sets. The Opus link runs one way: Opus 5 can't read blocks from Fable 5 or Mythos 5, so sending an analysis back to it leaves their reasoning unread.